**Question:** In the Anthropic Go SDK, I pass the destination ID to `TelemetryDestinations.Workspaces.List`, so I assume `Add` and `Remove` take the destination ID in the same spot. Right?

**Answer:** No. On the beta service `client.Beta.Organization.TelemetryDestinations.Workspaces`, `List` takes `destinationID` as its positional string, but `Add` and `Remove` take `workspaceID` there.

```go
client.Beta.Organization.TelemetryDestinations.Workspaces.Add(ctx context.Context, workspaceID string, params anthropic.BetaOrganizationTelemetryDestinationWorkspaceAddParams) (*anthropic.BetaTelemetryDestinationWorkspace, error)

client.Beta.Organization.TelemetryDestinations.Workspaces.Remove(ctx context.Context, workspaceID string, params anthropic.BetaOrganizationTelemetryDestinationWorkspaceRemoveParams) (*anthropic.BetaDeletedTelemetryDestinationWorkspace, error)
```

Both methods target /v1/organizations/telemetry_destinations/{destination_id}/workspaces/{workspace_id}, with `Add` sending POST and `Remove` sending DELETE. Each has its own params struct and its own return type: `Add` gives you a `*anthropic.BetaTelemetryDestinationWorkspace`, and `Remove` gives you a `*anthropic.BetaDeletedTelemetryDestinationWorkspace`. Both kinds of ID are plain strings, so check which one you pass.